Imagine that one customer leaves and a company on Claude Platform routes a second customer through the Enterprise Frontier Safeguards workspace and user profile that belonged to the first. The second customer's safety data would then go to the departed customer's bucket and key. The cause is a link that can't be edited or removed, so the workspace and profile must never be reused this way. The Admin API creates that link from the `user_profile_id` field of the create-workspace request (Java `userProfileId`, PHP `userProfileID`, C# and Go `UserProfileID`).